**How long before Claude Desktop restarts for a version we pushed?**

*Terse question: we block auto-updates, push builds ourselves, and have the self-restart on. Can we control the delay?*

Yes, with `installedUpdateEnforcementHours` ("Installed-update enforcement window"), an integer from 1 to 72 supported since version 3.6556.1. It sets how many hours pass before Claude Desktop restarts for a newer version installed while the app was open. It applies only while `disableAutoUpdates` is on and the restart controlled by `installedUpdateEnforcementEnabled` is on.

Left unset, Claude waits 72 hours and then waits for the device to be idle, which means 10 minutes without input. Setting any number removes that idle wait, though the restart still holds while Claude is mid-task on the device.